Device-Related Complications is a heading that the clinical-trial-protocol skill, from Anthropic's life-sciences repository, includes in its safety analyses for trials of devices. Under it, the protocol addresses device malfunctions by frequency and type, device-related infections, and the need for device removal or revision. It also calls for a comparison to predicate device rates, but only if those rates are available.